**Five tool names and the plugin they belong to**

Five tools appear together on one Claude marketplace listing. Three of their names begin with `get_`: `get_kahoot`, `get_kahoot_editor_url`, and `get_workspaces`. The other two are `create_or_update_kahoot` and `preview_kahoot`. Four of the five names contain the word "kahoot", and `get_workspaces` is the exception. All five are provided by the Kahoot! plugin for Claude, which its listing presents as a way to turn a topic, document, or link into a live, interactive learning session.